Restrict organization creation is a control in the Claude centralized management console at admin.claude.com, a beta on Enterprise plans. It blocks new organizations, including personal accounts, on the company's verified domains. Parent owners and admins find it in the Security section of the Organizations page. The same page shows every child organization, meaning each individual Claude organization under the company's parent organization, in one place with its type and ID.